`case_ids` tells you what a Safety Notice, a message from Anthropic in Enterprise Frontier Safeguards (beta), is about. It lists Safety Case IDs, and an empty list means the notice concerns your organization as a whole. The file also has `schema_version`, `created_at`, `respond_by`, and an `id` that starts with `rvn_` and names the file. `kind.type` is `response_requested`, `warning`, or `question`. The text sits in `message`, which runs up to 2,000 characters and never quotes a Transcript, the readable copy of a message.